# How to Check the Mandatory Metadata in ASM Output

The instrument-data-to-allotrope skill, part of the bio-research plugin in Anthropic's knowledge-work-plugins repository, says that every output in the Allotrope Simple Model (ASM), a JSON format for lab instrument data, must include two metadata documents. These steps follow its schema overview.

**Step 1. Confirm the data system document.** It needs seven fields:

- `ASM file identifier`: the output filename
- `data system instance identifier`: a system ID, or "N/A"
- `file name`: the source input filename
- `UNC path`: the path to the source file
- `ASM converter name`: the parser identifier, for example "allotropy_beckman_coulter_biomek"
- `ASM converter version`: a version string
- `software name`: the instrument software that generated the source file

**Step 2. Confirm the device system document.** Look for `equipment serial number` (the main instrument's serial), `product manufacturer` (the vendor name) and `device document`, an array of sub-components such as probes and pods.

**Step 3. Inspect each sub-component.** Every entry has a standardized `device type` such as "liquid handler probe head", a `device identifier` that is a logical name such as "Pod1" and not the serial number, its own `equipment serial number` and its own `product manufacturer`.

**Step 4. Move on to schema validation.** The overview's Python sketch starts like this:

```python
import json
import jsonschema
from urllib.request import urlopen

with open("output.json") as f:
    asm = json.load(f)

schema_url = asm.get("$asm.manifest", {}).get("$ref")
```

The overview warns that this is simplified, and that full validation requires resolving `$ref` references.